An amateur orchestra's librarian uses a small C# app that answers questions from program notes and PDF composer biographies. Its developer can see that references come back with each reply, but the objects in the list don't offer the page numbers or character offsets he wants to display.

Each entry in `TextBlock.Citations` in the Claude API C# SDK is a `TextCitation`, a union: a wrapper holding one of several concrete location types. It has to be unwrapped, and there are two ways. Pattern matching on `.Value` handles several types in one statement:

```csharp
switch (citation.Value)
{
    case CitationCharLocation c:   // program notes as plain text
        Console.WriteLine($"chars {c.StartCharIndex}-{c.EndCharIndex}");
        break;
    case CitationPageLocation p:   // PDF biographies
        Console.WriteLine($"pages {p.StartPageNumber}-{p.EndPageNumber}");
        break;
}
```

The alternative is calling one of the union's own methods for a single type: `TryPickCitationCharLocation`, `TryPickCitationPageLocation`, `TryPickCitationContentBlockLocation`, `TryPickCitationsSearchResultLocation` or `TryPickCitationsWebSearchResultLocation`. Note that the final two spell `Citations` in the plural.